**Allow network egress**

Allow network egress is a Claude Enterprise setting at Organization settings > Capabilities > Code execution. In the new unified Claude experience (Chat and Cowork unified), agentic work runs in an isolated cloud sandbox, and this setting decides which internet destinations code in that sandbox can reach. It has four options: off, package managers only, a custom list of domains, or all domains. For Enterprise it is off by default.